Giving Claude access to outside data and callable tools normally means writing a great deal of repetitive integration code by hand. A developer who wants to avoid that chore can put a communication layer between the application and those services, one that delivers the context and tools ready-made. That layer is the Model Context Protocol, abbreviated MCP.